**"Ask your IT team to fix the configured SSH program"** is an error card that Claude Desktop can show when an SSH remote session fails to connect. Select **View details** on the card to see the path of the program involved. One cause lies with the program that the `sshClientPath` setting names: it is missing, it can't be run, or it is too old. Windows devices have a further cause, where that program doesn't meet the conditions for a Git for Windows client or for a client installed per user.